**Q: How can my agent loop tell whether Claude wrapped up its answer or is asking to use a tool? I'm calling the Messages API directly.**

Read `stop_reason` on the response from POST `/v1/messages`. The value `"end_turn"` means the model reached a natural stopping point. The value `"tool_use"` means the model called one or more tools, so write the handler to expect several calls rather than exactly one.

These are two of eight possible values, and a loop that checks only these two will miss the rest: `max_tokens`, `stop_sequence`, `pause_turn`, `refusal`, `model_context_window_exceeded` and `schema_enforcement_failed`. With `schema_enforcement_failed` in particular, any tool calls in the response must not be run.